# The webhook endpoint in a Zoom RTMS server

A server that consumes Zoom Realtime Media Streams (RTMS) hears about streams through a webhook, an HTTP route that receives event notifications. The RTMS quickstart in the Zoom plugin for Claude, a partner-built plugin in Anthropic's knowledge-work-plugins repository, sets out two duties for this route.

The first duty concerns timing. The quickstart's comment reads "CRITICAL: Respond 200 IMMEDIATELY before any processing!", and its `/webhook` route accordingly opens with `res.status(200).send()`, ahead of reading the request body.

The second duty is the URL validation challenge, which arrives as the event `endpoint.url_validation`. Its payload contains a value called `plainToken`. The server computes an HMAC-SHA256 digest of that value, using the webhook secret token as the key, and encodes the digest in hexadecimal. The answer is a JSON object with the original token and the digest:

```javascript
if (event === 'endpoint.url_validation') {
  const hash = crypto
    .createHmac('sha256', process.env.ZOOM_SECRET_TOKEN)
    .update(payload.plainToken)
    .digest('hex');
  return res.json({ plainToken: payload.plainToken, encryptedToken: hash });
}
```

The key in this computation is `ZOOM_SECRET_TOKEN`, one of three variables that the quickstart places in a `.env` file. It holds the webhook token, which a developer finds under Feature → Webhook. The other two variables, `ZOOM_CLIENT_ID` and `ZOOM_CLIENT_SECRET`, come from a different place, the app's App Credentials. Because the names of the client secret and the secret token are similar, it helps to remember that the validation digest is keyed with the secret token.